# How to start a new conversation that reuses Claude's memory (Python)

Use this procedure when an earlier conversation has already written notes with Claude's memory tool (`memory_20250818`) and a new task should benefit from them. The tool keeps its notes as files under `/memories`, and those files survive the start of an entirely new conversation. The steps follow the Claude Cookbook tutorial "Memory & context management with Claude Sonnet 4.6" (May 22, 2025), whose `run_conversation_loop` function drives the turns.

1. Build a new `messages` list that holds only the new user request. The earlier conversation is not copied in.
2. Pass the memory handler again. Here `client`, `MODEL` and `memory` are the client, model name and memory handler set up before this step.

```python
with open("memory_demo/sample_code/api_client_v1.py", "r") as f:
    code_to_review = f.read()

messages = [
    {"role": "user", "content": f"Review this API client code:\n\n```python\n{code_to_review}\n```"}
]

response = run_conversation_loop(
    client=client,
    model=MODEL,
    messages=messages,
    memory_handler=memory,
    system="You are a code reviewer.",
    max_tokens=2048,
    max_turns=5,
    verbose=True,
)
```

3. Read the printed output to confirm that memory was consulted. In the tutorial's run, Claude Sonnet 4.6 opened the conversation with `view /memories` and followed it with `view /memories/review.md`, both before reviewing the new code.

One command served both purposes, because `view` accepts either a directory or a file. Pointed at `/memories`, it returned a listing headed `Directory: /memories` with the entry `- review.md`. Pointed at `/memories/review.md`, it returned the file's contents with each line numbered, starting with `1: # Code Review: Multi-threaded Web Scraper`.